The stock database at a family winery sits behind a firewall, wrapped in a Model Context Protocol (MCP) server, and its developer has let Claude reach it with `claude-sonnet-4-6`. Before harvest she wonders whether moving to `claude-opus-5-6` would put that private connection on firmer footing.

It would not change the status. The connection is an MCP tunnel on Claude Platform, which links a workspace to private MCP servers, and MCP tunnels are in research preview on every model. No model has them at a more mature stage. Whichever model she picks, tunnels come as-is, with no uptime, support or continuity commitment. They depend on Cloudflare, which makes no availability commitment for the transport, and Anthropic may modify or discontinue them at any time. Access is requested at https://claude.com/form/mcp-tunnels.